# Glossary: four terms for prompting Claude Sonnet 5

**Agentic behavior.** This term covers a model's readiness to call tools and to check its own work in self-verification loops. By default, Claude Sonnet 5 does both more readily than Claude Sonnet 4.6. Settings move the tendency in either direction. Effort at `high` or `xhigh` brings substantially more tool usage in agentic search and coding, while disabling thinking with `thinking: {type: "disabled"}` leaves the model less inclined to reach for tools or to consider a search.

**Status scaffolding.** Developers use this name for prompt text that forces interim messages during a long run, for example "After every 3 tool calls, summarize progress." Claude Sonnet 5 already sends the user regular, higher-quality updates across long agentic traces, so trying the agent without such a rule is worthwhile.

**Literalism.** Claude Sonnet 5 reads a prompt explicitly and does not infer requests that were never made. The benefit is precision. It generally performs better on structured extraction, on pipelines that need predictable behavior, and on API use cases whose prompts have been carefully tuned.

**"AI slop" aesthetic.** Users apply this label to generic-looking frontend output. A brief `<frontend_aesthetics>` block in the system prompt steers Claude Sonnet 5 away from it. The block rules out four things:

- overused font families: Inter, Roboto, Arial and system fonts
- cliched color schemes, above all purple gradients on white or dark backgrounds
- predictable layouts and component patterns
- cookie-cutter design with no context-specific character

In their place it asks for unique fonts, cohesive colors and themes, and animations for effects and micro-interactions.